**In the Zoom plugin's build-zoom-rest-api-app skill, SCIM provisioning is filed with the Advanced references next to GraphQL, isn't it?**

It's in a different group. The skill, part of the partner-built Zoom plugin in anthropics/knowledge-work-plugins, places SCIM 2.0 provisioning APIs (`references/scim2.md`) under Infrastructure. That group also holds Zoom Rooms (`references/rooms.md`), rate limit details (`references/rate-limits.md`) and QSS, short for Quality of Service Subscription (`references/qss.md`).

GraphQL does belong to the Advanced group, where the GraphQL API is marked as beta (`references/graphql.md`). The other Advanced references are AI Companion (`references/ai-companion.md`), authentication (`references/authentication.md`), and `references/openapi.md`, which covers OpenAPI specs, Postman and code generation.